An agency builds Claude account login for three customers: a museum, a bike shop, and a choir. Each registered app proves its identity differently, and the agency's developer wants to know which request fields change.

In Sign in with Claude (beta, so parameters can change), the answer depends on how the app authenticates to `auth.claude.com`. The museum's app uses a client assertion, a short-lived JSON Web Token from its identity provider. It sends two fields:

- `client_assertion_type`, set to `urn:ietf:params:oauth:client-assertion-type:jwt-bearer`
- `client_assertion`, holding the JWT itself

The bike shop's app has a client secret, so it sends `client_secret` in place of both fields.

The choir's app is a public client, which has no client assertion. It omits `client_assertion_type` and `client_assertion`, and its code needs no function for reading an assertion file.